**When Claude Code drops a plugin's language server**

Printing non-protocol text to stdout gets a plugin's LSP server disconnected by Claude Code. So does an oversized message, meaning a body beyond 32 MiB or headers beyond 64 KiB. To learn which of these happened, start Claude Code with `--debug` and read the debug log, where an error states the cause. Each such disconnect is treated as a crash, so it counts for the server's `restartOnCrash` and `maxRestarts` settings.